# Troubleshooting: a Claude Code subagent is missing or won't launch

**Symptom:** you saved a subagent file, a Markdown file with YAML frontmatter, and Claude Code doesn't offer the subagent. The checks below apply to project, user and managed `agents` directories and to those under a directory added with `--add-dir`.

Start Claude Code with the debug log enabled:

```bash
claude --debug
```

**If the log records the file,** one of these problems caused the skip:

- The `name` begins with `-`, includes `:`, or runs past 256 characters.
- A `name` is present but `description` is missing.
- The YAML fails to parse. No fields are read, and the parse error is logged.

**If none of those apply,** Claude Code may have classed the file as documentation. That happens in two cases: the frontmatter lacks a `name`, or the opening `---` is not on the very first line, which makes the file look as though it has no frontmatter. Add the `name`, or move the marker to line one.

Plugin subagents differ here. One with no `name`, or with unparseable frontmatter, can still load under its filename.

**Symptom:** the subagent loads, but launching it produces an error that names entries from its tool list.

This is the usual outcome when not a single entry in `tools` resolves to a real tool. Correct the names, written either as a YAML list or as a comma-separated string:

```yaml
tools: Read, Grep, Bash
```

Deleting the `tools` line is another option, in which case the subagent inherits all tools available to subagents.